A program manager approved a batch of design alternatives and later finds that not all of them came out as models. He wants to see what happened to each one and why.

In Anthropic's claude-for-manufacturing plugin, that information sits in the variant manifest, the one-row-per-variant table emitted by the `design-space-explore` skill. Every row has a required `status`, which is one of five values: `generated`, `regeneration_failed`, `skipped`, `hand_authored` or `reused_existing`, the last available from contract version 4.

The explanation is in `status_detail`. It is a string or null, and it is required whenever the status is anything other than `generated`, to say why the variant failed or was skipped. A cleanly generated row can leave it null:

```yaml
status: generated
status_detail: null
```

The contract also says a failed variant is never dropped from the manifest, so he can expect a row with a reason for each failure.